"Why do whole paragraphs land at once?" asks a product manager reviewing a speechwriting tool. The developer has already ruled out buffering in the proxy and the browser, yet the agent's drafts still appear in complete chunks after a pause.

The buffering happens in Claude Managed Agents (beta, header `managed-agents-2026-04-01`). On the session event stream, response text arrives in `agent.message` events, and each of these is emitted only after the model request that produced it has completed. An app that renders nothing but `agent.message` events has no text to show while that request is still running, however its network layer is tuned.

Event delta previews are the feature for showing text earlier. They let an application render the response while the model is still generating it. The speechwriting tool uses them for the live typing effect its manager expects.